The same accepted risk pages the on-call engineer at a drone-photography service on every run of a newly pasted alert, which scans the whole history. She plans to limit it to records created in the last ten minutes.

A range is needed, but on a different clock. Claude Platform's sample Security posture detection queries leave the time range out, so whoever schedules them adds it. Unless a rule says otherwise, each run covers the time since that rule's last completed run, measured by `stored_at`, the samples' name for when you stored an activity. Filtering on the Compliance API Activity Feed field `created_at` is the wrong choice, because an activity can arrive late: one created before the window but stored inside it would be skipped.

She records when each run completes, and the next run selects activities stored after that point.